Kwame runs both ends of a library catalogue integration built on the Model Context Protocol (MCP). To be safe, he made the client and the server each dual-era, supporting modern versions (revision `2026-07-28` and later, with per-request `_meta`) as well as legacy versions (`2025-11-25` and earlier, with the `initialize` handshake). Now he asks which style the two will actually use together.

The pairing works, and the client tries modern first. On stdio its `server/discover` probe returns a `DiscoverResult` or an `UnsupportedProtocolVersionError`. On HTTP its first modern request succeeds or returns a modern error. If there is a mutually supported modern version, the client stays modern. For his catalogue traffic to use per-request metadata, Kwame needs the client and server to share at least one modern version, such as `2026-07-28`.